# Parser assumptions that break on Usage and Cost Analytics API rows

Code written against the legacy Usage and Cost API for a Claude Console organization tends to hard-code certain values. Each assumption below fails on the beta Usage and Cost Analytics API.

1. **"`amount` is a short string like `"123.45"`."** The cost endpoint returns six decimal places, so that value becomes `"123.450000"`. Amounts are in cents, and rows gain `list_amount` (cost at list prices) and `requests`. The `requests` value is `null` when grouping by `cost_type` or `token_type`.
2. **"Cost `service_tier` is `standard` or `batch`."** The actual tier is now reported. The cost endpoint also accepts every filter and `1m` and `1h` buckets.
3. **"Cost lines are identified by `description`."** That string and `group_by[]=description` are gone. Group by any of `model`, `cost_type`, `token_type`, `context_window`, `service_tier`, `inference_geo` and `speed`, which all fit in one request.
4. **"Every usage row names a model."** Code execution, which the legacy usage report excluded, appears as usage rows with `model: null`. Usage rows also add `total_tokens` and `requests`, and the legacy report had no request counts.
5. **"A `null` workspace is the default workspace."** The default workspace now has its real `workspace_id`. Claude Enterprise integrations with an Analytics API key are the exception, since `workspace_id` and `api_key_id` are both `null` for them.
6. **"Geo and tier always hold strings."** Usage with no geo or tier used to show `inference_geo: "not_available"` and `service_tier: "standard"`. Both are now `null`. The filter `inference_geos[]=not_available` still selects the rows that have no inference geo.